**`https://zoom.us/oauth/authorize` with PKCE**

`https://zoom.us/oauth/authorize` is the URL where a Zoom OAuth flow with PKCE (Proof Key for Code Exchange) begins. As shown in the Zoom plugin's PKCE guide, in Anthropic's knowledge-work-plugins repository, the app first generates a `code_verifier` (a random secret) and a `code_challenge` (its SHA256 hash), stores the verifier, and then redirects the user there with five query parameters. `generatePKCE()` is the guide's helper that returns the pair.

```javascript
const { code_verifier, code_challenge } = generatePKCE();
req.session.pkce_verifier = code_verifier;

const authURL = new URL('https://zoom.us/oauth/authorize');
authURL.searchParams.set('response_type', 'code');
authURL.searchParams.set('client_id', process.env.ZOOM_CLIENT_ID);
authURL.searchParams.set('redirect_uri', process.env.ZOOM_REDIRECT_URL);
authURL.searchParams.set('code_challenge', code_challenge);
authURL.searchParams.set('code_challenge_method', 'S256');

res.redirect(authURL.toString());
```